A finding cannot be dismissed in advance in Claude's pull request review crew, the `pr-review-crew` quickstart in anthropics/claude-quickstarts: a dismissal covers only findings that existed when the comment was posted, and a dismissed name like B2 is never reused for a new finding. To change a dismissal, a person writes a fresh comment for that finding, which supersedes the previous one; editing a comment has no effect, because edited comments are ignored. These rules govern the `/crew dismiss` command, which must be the start of the comment's first line.